**Cost-plausibility screen: inputs to the projection**

The cost-plausibility screen decides which Claude model tiers belong in a model × effort cost-search grid, and it works from a projected cost for each candidate's low-effort cell. The projection multiplies the tier's token prices by a billing texture (the workload's token-usage profile) taken at matched, low effort. The round-0 diagnostic has already bought that low-effort texture on the old model. Where only the texture from the baseline's own effort level exists, it is discounted by the measured round-0 effort ratio before the bar is applied.